**`OpenTelemetrySdk.builder()` as step two of five (Anthropic Java SDK)**

`OpenTelemetrySdk.builder()` starts the chain that registers a tracer provider globally, and it is the second of five steps in OpenTelemetry tracing setup for the Anthropic Java SDK. Before it, an `SdkTracerProvider` is built. After it come client creation, the Claude API calls, and `tracerProvider.close()`. Registration must be complete before the first call that should be traced.

```java
var tracerProvider = SdkTracerProvider.builder()
    .addSpanProcessor(SimpleSpanProcessor.create(LoggingSpanExporter.create()))
    .build();
OpenTelemetrySdk.builder()
    .setTracerProvider(tracerProvider)
    .setPropagators(ContextPropagators.create(W3CTraceContextPropagator.getInstance()))
    .buildAndRegisterGlobal();

var client = AnthropicOkHttpClient.fromEnv();
// ... make calls ...
tracerProvider.close();
```